**`--domain` and the location of the MCPv1 TXT record**

The `--domain` flag of `mcp-publisher login dns` names the exact domain where the official MCP Registry (in preview) expects the MCPv1 TXT record, the DNS entry holding the proof record. With `--domain example.com`, the record belongs at `example.com`, not at a selector such as `_mcp-auth.example.com`. The Registry knows two wrong selectors, `_mcp-auth.<domain>` and `_mcp-registry.<domain>`. If a well-formed MCPv1 record exists at one of them and none exists at the requested domain, the returned error specifically identifies the misplaced record.